**Can one update turn a Claude Tag allow rule into a block rule? Same tiny payload as usual?**

An update can make the switch, but the request has to carry more fields. In the Claude Tag API (beta, Claude Enterprise organizations only), these rules are called domain entries, and each has an action of `allow` or `block` for the hosts that it names in a Bundle. An update that only changes which requests an entry matches can be small, such as a new `methods` list, because omitted fields keep their values. Moving an entry from allow to block, or from block to allow, requires more than that. Check the Claude Tag domain fields and rules reference for what to send before you write the request.